A Claude Code user who types `/plugin install` followed by `name@marketplace` or a git address may see a message from their organization after the install succeeds. This behavior needs Claude Code v2.1.339 or later. The message is the string that an administrator placed in the managed-only `pluginTrustMessage` setting, the same text that is added to the trust warning in the `/plugin` details pane, for example a note that internal plugins are approved by IT.